An appliance-repair app lets technicians hand Claude a wiring manual as a PDF and ask questions about it. The developer can either put the document in the request or upload it first, and asks what the choice changes.

PDF support in the Claude Messages API (`/v1/messages`) is eligible for both zero data retention (Legacy ZDR and the beta EFS ZDR) and HIPAA readiness, which are data handling arrangements between Anthropic and an organization. The HIPAA eligibility applies to PDFs sent inline, as part of the Messages API request.

It does not apply to PDFs supplied through the Files API (`/v1/files`). That API is eligible for neither arrangement and retains a file until it is explicitly deleted or reaches its configured expiration. An organization processing a PDF under HIPAA readiness therefore sends it inline.